**I'm new to Docker and followed along with `/create-docker-mcp-tunnel`, but the proxy container quits right away saying `open /data/tls.key: permission denied`. The file is definitely there, so what's going on?**

The file exists, but the proxy is not allowed to read it. mcp-proxy, Anthropic's proxy container in the MCP tunnel stack, runs as a non-root user, and this error appears when the key file has mode `0600`. The proxy reads the key from `/data/tls.key`, which the Compose file mounts from the `data` folder in your deployment directory. The fix given by the `/create-docker-mcp-tunnel` command, from the mcp-tunnels plugin in anthropics/claude-plugins-official, is to change the file's mode:

```bash
chmod 644 data/tls.key
```

Keep in mind that this command builds a setup meant for local testing.